**Forked subagents in Claude Code**

A fork is a kind of Claude Code subagent that does not begin with fresh context. For a fork, Claude Code loads the parent's conversation so far, the parent's system prompt, and the parent's tools. This differs from other subagents, whose fresh, isolated context includes their own system prompt and whatever the lead agent passes in the prompt.